**Connector endpoints in the Connectors API**

`GET /v1/organizations/connectors` and `GET /v1/organizations/connectors/{connector_id}` return an organization's connectors, including any that Anthropic added. Each one shows whether it's on, which tools it restricts, and who added it. `GET /v1/organizations/connectors/{connector_id}/rbac_roles` returns what each custom role allows on one connector. These endpoints are part of the Admin API's Connectors API, in beta for Claude Enterprise organizations and unavailable with HIPAA readiness enabled.

```bash
curl --fail-with-body -sS \
  "https://api.anthropic.com/v1/organizations/connectors/$CONNECTOR_ID/rbac_roles" \
  -H "x-api-key: $ANTHROPIC_COMPLIANCE_ACCESS_KEY" \
  -H "anthropic-version: 2026-10-21" \
  -H "anthropic-beta: ce-connectors-2026-09-16"
```